**Earlier prompts appearing in events from a continued task session**

Prompts, responses, tool inputs, and tool results from an earlier run of a Cowork scheduled task in the cloud can show up in new OpenTelemetry events when a user continues that run's session and **Full model API traffic** is selected. More generally, such a continued session can export content that an admin selected after the run. Existing cloud tasks otherwise adopt a new selection at their next run that starts its own session. The setting involved is Content capture, a set of checkboxes that some Team and Enterprise organizations have under Monitoring in Data and privacy.